Twice in a row, the authentication check returned nothing for the person who looks after a film festival's screening-schedule assistant. Her instinct is to rerun the whole script from the top and hope.

She is replacing the connect token of an MCP tunnel in Claude Enterprise on Docker Compose, where a second tunnel client briefly runs with the new token. Empty output a second time, or `at capacity`, calls for recovery, which has a set order, all in the same shell:

1. Read `docker logs "$NEW"`, then run `docker rm -f "$NEW"`. `$NEW` holds the second client's container ID.
2. If the cause can't be corrected immediately, store the old token in `data/connect-token` again. The old client keeps serving but reads that file if it restarts.
3. Correct the cause. For `at capacity`, follow the "The tunnel is at capacity" guidance.
4. Start again at **Store the new token**.